A law firm or legal department that wants tips on rolling out Claude internally, examples from customers across the legal industry, or a walkthrough of each Claude product can find all three in one Anthropic document. That document is the guide titled "Claude for the legal industry," whose foreword sets out these three kinds of content.